CREparser Lease Abstraction, a connector in the Claude marketplace, takes an attached lease and returns a lease abstract, meaning a summary of the lease's terms. The abstract covers parties, premises, rent and escalations, expenses, deposit, renewal, termination, assignment and holdover. Its listing ends that list with "and more", so these named items are not the full set of terms covered.